An analyst at an online language school wants numbers: overall site figures, how learners move through the sign-up steps, and how two landing pages stack up against each other. She wonders whether Claude could calculate such things from her company's analytics.

The Contentsquare plugin for Claude, listed in the Claude marketplace, includes six tools whose names start with "compute":

- `computeSiteMetrics`
- `computeFunnel`
- `computeImpact`
- `computeJourney`
- `computePageComparison`
- `computePageGroupMetrics`

Going by their names, three line up with her questions: `computeSiteMetrics` for site figures, `computeFunnel` for the sign-up steps and `computePageComparison` for the two pages. The other three are named for impact, journeys and page group metrics. Contentsquare is an experience analytics platform, and its listing tells users to ask Claude about their analytics in natural language.